Chidi's insurance-software team buys model access through a cloud provider and has placed an LLM gateway, a forwarding service on its own infrastructure, in front of it. He needs to know which address variable sends Claude Code there.

When a gateway fronts a cloud provider, Claude Code is pointed at it through a provider-specific base URL, set together with the variables for that provider:

* Amazon Bedrock: `ANTHROPIC_BEDROCK_BASE_URL`
* Google Cloud's Agent Platform: `ANTHROPIC_VERTEX_BASE_URL`
* Microsoft Foundry: `ANTHROPIC_FOUNDRY_BASE_URL`
* Claude Platform on AWS: `ANTHROPIC_AWS_BASE_URL`

Using one of these is the exception to setting `ANTHROPIC_BASE_URL` in every rollout. With Amazon Bedrock and Google Cloud's Agent Platform, Claude Code also switches to that provider's native request format, so Chidi should expect requests in that format at his gateway if he uses either.